**Q: I've installed the hookify plugin but I'm short on ideas. What sorts of rules does its help suggest?**

The hookify help shows three example use cases, each tied to a different `event` value. For preventing dangerous commands, `block-chmod-777` uses `event: bash` and `pattern: chmod\s+777`, and its message calls chmod 777 a security risk and advises specific permissions instead. For debugging code, `warn-console-log` uses `event: file` and `pattern: console\.log\(`, with a reminder to remove debug logging before committing. The third, `require-tests`, asks whether tests were run before finishing:

```markdown
---
name: require-tests
enabled: true
event: stop
pattern: .*
---

Did you run tests before finishing? Make sure `npm test` or equivalent was executed.
```